Marisol has just taken over a shared Linux build server that a game studio's developers reach from Claude Desktop. Home directories there are mounted so that nothing can run from them, yet the developers' coding sessions work. She wants to know where the programs behind those sessions live.

The server was prepared for Claude Desktop SSH remote sessions with preinstalled programs. In such a session, Claude Desktop runs two programs on the host: a remote server and the Claude Code engine. On a prepared host, the administrator installs them in this folder:

```
/usr/libexec/claude-desktop-ssh
```

Marisol may find several versions there, because each release's programs are installed beside the old ones for devices that haven't updated yet. Devices use these copies when the `sshHostProgramsPreinstalled` key is delivered to them through device management. Preinstalling is what lets a Linux host with `noexec` home directories serve SSH remote sessions.